**Usage shown under the old tag value**

A report may place recent usage under a value that a project no longer has, or leave it with no value, shortly after the project was retagged. The attribution is usually corrected within 1 or 2 days. What lies behind it is the delay in reporting for project tags, the beta feature of the Claude Admin API: changes can take some hours before reports pick them up.